**Multi Round-Trip Requests (MRTR) in MCP 2026-07-28**

Multi Round-Trip Requests, abbreviated MRTR, is the pattern that the 2026-07-28 version of the Model Context Protocol (MCP) specification introduced so that a server can obtain more input from a client while handling that client's request. It replaced the previous approach, in which a server sent its own server-initiated requests to the client. The replacement was a breaking change: the older pattern of server-initiated requests is no longer supported in that version of the protocol.